The Configuration Interaction Audit, stage 3 of the attack-surface-analysis skill in the Claude Security plugin for Claude Code, tells Claude to record doc-vs-code mismatches immediately while it inventories a target's runtime configuration. A doc-vs-code mismatch is a place where the documentation and the code disagree. Three kinds are named: undocumented options, options that are accepted but never read, and wrong documented defaults.